**Silencing Claude in multi-person Slack DMs**

Keeping Claude active in one-to-one DMs and workspace channels while silencing it in multi-person direct messages is not a combination Claude Tag supports. Turning off those replies comes only with turning Claude off in one-to-one DMs or the workspace's channels. Targeting a single conversation doesn't work either, whether the goal is disabling Claude there or giving it a particular bundle. Claude Tag has neither a dedicated switch nor individual settings for group DMs.